`max_tokens` caps how long a generated response from the Claude API can be, which prevents overly long outputs. The cap is hard: once the response reaches that many tokens, the API cuts it off, perhaps in the middle of a sentence or a word. As a latency technique it is blunt, and the truncated output might need post-processing. It usually fits best with multiple-choice or short-answer responses in which the answer appears right at the beginning.